A lawyer spent part of last week on a research conversation about a contract dispute, got pulled onto a trial, and now wants to resume without explaining the whole matter again. The Clio plugin for Claude lets users pick up where they left off, continuing earlier conversations instead of starting over. Its tool list includes four tools named for this work: `list_conversation_history`, `get_conversation_messages`, `get_conversation_metadata` and `continue_conversation`. He asks Claude to go back to the earlier conversation and carry on with it, then adds his next question there. The plugin requires Clio Work, and which features he has depends on his plan.